# Lab: Predict Which Skills the Agent Gets

Study the setup, write down your predictions, then compare them with the answers. The platform is Claude Managed Agents (beta), where skills are on-demand resources that are either attached to the agent or discovered in a mounted GitHub repository.

The agent is defined with the Python SDK, whose `skills` keyword argument takes a list of dicts:

```python
agent = client.beta.agents.create(
    name="Financial Agent",
    model="claude-opus-5-6",
    system="You are a financial analysis agent.",
    skills=[
        {"type": "anthropic", "skill_id": "xlsx"},
        {"type": "custom", "skill_id": "skill_abc123", "version": "latest"},
    ]
)
```

A cloud-sandbox session mounts two repositories as `github_repository` resources:

```
repo-a/.claude/skills/forecast/SKILL.md
repo-a/skills/tax/SKILL.md
repo-a/services/ledger/.claude/skills/reconcile/SKILL.md
repo-b/.claude/skills/forecast/SKILL.md
repo-b/.claude/skills/cleanup/SKILL.md   (arrived yesterday in a merged external PR)
```

**Predict:** which skills are available at session start?

**Answers**

- *`xlsx` and `skill_abc123`:* available. They are attached to the agent definition and coexist with repository skills.
- *`forecast`:* available twice. Matching names from two mounted repositories don't displace each other, and each is announced with its own path.
- *`tax`:* not discovered, because its `skills/` directory lies outside `.claude`.
- *`reconcile`:* not discovered by the scan, since its `.claude/skills` sits in a package subdirectory. It can still surface when the agent reads files under `services/ledger`.
- *`cleanup`:* available, although nobody on the team may have read it. Repository skills are agent instructions, and the platform loads them at session start with no review step. A merged external PR, a contributor or a compromised dependency can each change that directory, which is why only trusted repositories should be mounted.

The total is five skills: two attached and three discovered.